**Is Claude in Chrome session coverage production-grade yet?**

*Our rollout includes Chrome, Claude Science, and Microsoft 365. I'd like to label each data source correctly in our integration.*

Label Claude in Chrome and Claude Science as beta and Claude for Microsoft 365 as stable. Maturity in the Compliance API depends on the product that the session came from:

| Coverage | Sessions |
| --- | --- |
| Stable | Cowork, Claude Code, Claude for Microsoft 365 |
| Beta | Claude Science, Claude in Chrome, Claude Tag, the new projects experience, and the Claude add-ins for Google Docs, Google Sheets, and Google Slides |

The stable label applies to the local and remote session endpoints for those three products.